**Q: Am I right that Flatiron Health's endorsement of Claude is about research on data, not clinic paperwork?**

That's right. Allison Candido, Chief Technology Officer of Flatiron Health, speaks about researchers and datasets in her testimonial on Anthropic's healthcare solutions page for Claude. She says: "For the first time, our researchers can truly converse with our datasets." She then lists what that involves: scrutinizing treatment patterns, understanding real-world disease trajectories, and generating novel insights that, in her words, "simply weren't accessible before." This is Flatiron Health's own account of its researchers' experience, given by its CTO.